Suppose a team builds a staff-only web tool with the Anthropic TypeScript SDK and wants to place its Claude API key in the front-end code to skip writing a server. Limiting the audience to employees does not protect the key. Every person with access to the webpage could extract it and spend it on any action the key is allowed to perform. For that reason, internal tools follow the same guidance as public ones: send Claude API requests from a back end that you control.